**Q: Why Claude for Grant Guardian rather than another model?**

The Patrick J. McGovern Foundation (PJMF) evaluated multiple AI models for Grant Guardian, its tool for reviewing nonprofit finances before grants are awarded, and chose Claude for reasons tied to its mission as a responsible AI-focused philanthropy. According to Anthropic's case study, one main driver was value alignment with Anthropic. PJMF particularly valued Claude's approach to data privacy. That mattered because Grant Guardian would handle confidential financial documents and grant applications from nonprofits, so the foundation needed confidence in its AI partner's data handling practices and wanted to maintain the trust that philanthropic relationships depend on.